**Q: My understanding is that Claude Tag commands can never have anything after them. Is that true of every one?**

It's true of six, but four commands accept something extra after the `!` word:

- `!fast` works alone, or followed by `on` or `off`.
- `!feedback` accepts text after the command.
- `!fork` also accepts text after the command.
- `!scheduled` accepts a channel mention or a channel ID.

For example, this turns fast mode off:

```text
@Claude !fast off
```

With `!fast`, any text other than `on` or `off` makes the message an ordinary prompt. The commands that must be sent with nothing after them are `!help`, `!configure`, `!restart`, `!status`, `!mute`, and `!unmute`; extra words turn those into ordinary prompts too.